**Does `skills` on a subagent block the skills I don't list?**

Q: I put one skill name in my subagent's `skills` list, expecting it to be the only skill allowed. The subagent invoked another one anyway. Bug?

A: That is the intended behavior. In the Python Agent SDK (`claude-agent-sdk`), the optional `skills` field of `AgentDefinition` is a preload list, not a restriction. The skills you name are loaded into the agent's context at startup. Any skill you didn't name can still be invoked through the Skill tool.

```python
from claude_agent_sdk import AgentDefinition

agent = AgentDefinition(
    description="Reviews code changes",
    prompt="You are a code reviewer.",
    skills=["review-checklist"],
)
```

Here `review-checklist` stands for one of your own skill names, and it is in context from the start.